The review flow in SEP-1850, accepted on 2025-11-28, defines how the status of a Model Context Protocol (MCP) proposal, or SEP, progresses:

```
Draft → In-Review → Accepted → Final
```

Besides this main path, SEP-1850 defines four additional terminal states: `Rejected`, `Withdrawn`, `Superseded` and `Dormant`. SEP-1850 itself completed the path and holds Final status as a historical record of the accepted design.